What a company demands from AI vendors, what it would accept as a fallback and what it would never accept are captured in three columns by the AI Governance plugin in Anthropic's claude-for-legal repository. The rows cover six contract terms, namely data use, auditability, liability for AI outputs, incident notification, human review rights and model change notification. The vendor AI term that counts as an automatic no gets its own entry, "The one thing". Both belong to the Vendor AI governance section of the `ai-governance-legal` practice profile template.